**I thought plugin skills in Claude Cowork were fixed as shipped. After a long session getting a competitor brief just right, do I have to repeat all my corrections next time?**

No, a plugin skill is only a starting point. You can customize it with your own practices and expertise, or save the work you just did as a skill of your own. For `/competitive-brief`, the competitive analysis skill in the Product Management plugin, send this in the same task:

```text
Make what we've done in this task so far into a skill, or edit the /competitive-brief skill with my feedback.
```

It takes a few minutes of conversation, and from then on the skill runs with your standards.